# What the List Files Endpoint of the Claude API Returns

A `GET` request to `/v1/files` on the Claude API lists files. The response carries metadata about each file in an array named `data`, along with a `next_page` cursor for fetching further results. Each element of `data` is a FileMetadata object:

```json
{
  "data": [
    {
      "id": "file_011CNha8iCJcU1wXNR6q4V8w",
      "created_at": "2025-04-15T18:37:24.100435Z",
      "filename": "document.pdf",
      "mime_type": "application/pdf",
      "size_bytes": 102400,
      "type": "file",
      "downloadable": false,
      "expires_at": "2025-05-15T18:37:24.100435Z"
    }
  ],
  "next_page": "next_page"
}
```

Six fields describe every file. The `type` is always the string `"file"`. The `id` identifies the object uniquely, and both its format and its length may change over time. Creation time appears in `created_at` as an RFC 3339 datetime string. The `filename` is the original name of the uploaded file and holds between 1 and 500 characters, while `mime_type` holds between 1 and 255. The size is reported in `size_bytes`, a number that is never below 0.

Two further fields are optional. The boolean `downloadable` states whether the file can be downloaded, and its default is `false`. The `expires_at` field gives the RFC 3339 datetime at which the file expires and is no longer available for download. A null value there means that the file does not expire. When a file was uploaded with `expires_in_seconds`, `expires_at` equals the upload time plus that number of seconds.

In the response above, `document.pdf` is a 102400-byte PDF that was created on April 15, 2025, is not downloadable, and expires on May 15, 2025.